**Structured outputs does not guarantee correct details**

Structured outputs in the Claude API controls the shape of a reply, meaning its fields and value types. A finished reply from Claude Opus 5 follows the JSON schema, but it can still contain a wrong detail. A repair ticket might have all of its fields and name the wrong apartment. Before an app acts on the JSON, it should verify such details, for example by checking that the tenant lives in the apartment on the ticket before sending a worker.